A developer who wants the SDK to resend a refused Claude request to other models, chosen in a list of their own, can get that behavior from a middleware. It is offered in beta on Microsoft Foundry, on Claude Models on Google Cloud in both the Google managed and Anthropic managed forms, on Claude Platform on AWS, on Amazon Bedrock including bedrock-runtime, and on the Claude API. Claude Platform calls this feature client-side fallback.